**Can support repoint our existing workspace at a new key?**

We created a fresh key in Google Cloud KMS and want our production Claude Platform workspace to use it. Is that a settings change or a ticket?

**Answer:** A workspace keeps the key it was given. Attaching a customer-managed key (CMEK), the encryption key you hold in your own key management service, is permanent on Claude Platform: you can't detach it or swap it for another. Replace it by creating a new workspace, attaching the new key there and moving your traffic over. Attach the key before the new workspace serves traffic, because it can take up to a day to take effect on one that already does. CMEK access comes through Enterprise Frontier Safeguards (in beta) or Enterprise Data Controls.